The `anthropic-managed-agents-*` headers (`anthropic-managed-agents-session-id`, `anthropic-managed-agents-agent-id`, and `anthropic-managed-agents-environment-id`) are limited to one kind of request: model calls from a self-hosted Claude Managed Agents server whose inference provider is the Claude API. If `ANTHROPIC_BASE_URL` names a proxy or gateway, that proxy or gateway receives them. The server's periodic credential checks with the Claude API omit them, and the server never sends them under any other inference provider.